**A token refresh revokes the previous access token**

Each time your app refreshes a linked customer's OAuth tokens, the access token that it held before is revoked. Suppose one worker refreshes the tokens while another keeps sending Claude API requests with the old one. The customer's organization may still be connected to your user profile, yet the second worker's requests fail. In Claude Platform linked billing (beta), that failure is a 401 `authentication_error`, and "revoked" in its `error.message` can't by itself tell you that the connection ended.